A developer at a furniture retailer is puzzled by a support bot that sometimes gives vague delivery answers. The first specialist agent finds the order details, passes a short summary along, and the second agent answers from that summary alone. He asks what he would gain by joining the two.

The merge step of Anthropic's single-agent-loop-kit (`skill/steps/02-merge.md`) states the benefit directly: "Merging removes a handoff, and with it the summary that gets lost in the handoff." A handoff is the point where one subagent's work passes to the next. With one merged agent doing both jobs, that transfer no longer happens between them. The kit does not take the gain on faith, however. The merged agent is run as a new variant on the same eval and compared with the last variant that was kept.